A developer writing a real-estate listings backend is asked to match a colleague's setup in which tools are asynchronous. She searches the builder for the agent definition and is unsure where the switch lives. In Claude Managed Agents with the Java SDK (`client.beta()`), async tools are enabled on the session, at the moment it is created. Call `.asyncTools(...)` on the `SessionCreateParams` builder:

```java
import com.anthropic.models.beta.sessions.BetaManagedAgentsSessionAsyncToolsEnabledParams;
import com.anthropic.models.beta.sessions.SessionCreateParams;

var session = client.beta().sessions().create(SessionCreateParams.builder()
    .agent(agent.id())
    .environmentId(environment.id())
    .asyncTools(BetaManagedAgentsSessionAsyncToolsEnabledParams.builder().build())
    .build());
```

`BetaManagedAgentsSessionAsyncToolsEnabledParams` is built with no fields set, and it is imported from `com.anthropic.models.beta.sessions`, the same package as `SessionCreateParams`. The `agent` and `environment` variables hold objects created beforehand.